A hotel chain's Claude support chatbot began by answering check-in questions. It now also has to handle loyalty points, late checkout and booking changes, and the developer is sketching several new services to cope with the load of topics.

The architecture of a Claude chatbot can evolve as its complexity grows, but two lighter options should be considered before any further layers are added. The first is prompt engineering: confirm that the existing prompts are being used to their full effect and optimize them. The second is to give the prompt additional tools, which can include prompt chains, and check whether the required functionality can be reached that way.

For the hotel, that means refining the instructions about late checkout first, then trying a tool that retrieves booking details. If these cover the new requests, the extra services may be unnecessary.